**Choosing how to send async tool requests**

Direct calls to the Claude Messages API, made from a loop the developer writes, are the route for async tools. Handing that loop over to the SDK isn't possible, because its tool runner is not available with them. Submitting the requests in bulk fails too: the outcome is an `errored` result for each request that includes `status` or the wait tool, since batch processing doesn't work with async tools.